A travel-booking assistant runs on Claude Opus 5.6. The team already has a written plan for moving an older Claude Opus 5.5 service to Claude Fable 5.2 and wonders whether it needs a second plan from scratch.

It doesn't. Claude Opus 5.6 shares its prices, rate limits and default effort with Claude Opus 5.5, so most of the Claude Opus 5.5 steps carry over, with `claude-opus-5-6` as the ID that `claude-fable-5-2` replaces. The steps that differ concern model switches, fallback models, structured outputs and prefix checks.

One of those differences saves work. The prefix check fails when `system`, `tools` or earlier messages change mid-conversation and thinking blocks are then sent back. If the assistant's code already passes that check on Claude Opus 5.6, no retest is needed, since Claude Fable 5.2 looks for the same edits to earlier turns.